**Drug protocols and device protocols compared: references in the clinical-trial-protocol skill**

Anthropic's clinical-trial-protocol skill (anthropics/healthcare repository) supports drugs under the IND (Investigational New Drug) pathway and devices under the IDE (Investigational Device Exemption) pathway. In Step 4, the reference list that Claude is told to write differs between them.

**Shared by both.** The regulatory references are 21 CFR Part 50 (Protection of Human Subjects), 21 CFR Part 56 (Institutional Review Boards), ICH E6(R2) Guideline for Good Clinical Practice (November 2016) and the WMA Declaration of Helsinki (2013), plus additional FDA/EMA guidance relevant to the intervention or indication.

**The governing regulation.** A drug protocol cites 21 CFR Part 312, and a device protocol cites 21 CFR Part 812.

**Device-only entries.** A device protocol adds references such as the predicate device's FDA 510(k) Summary (K number), the De Novo Classification Order (DEN number), the FDA device classification with its product code, and Class II Special Controls Guidance.

**Manufacturer documents.** Either type lists the manufacturer's Investigator's Brochure or IFU (Instructions for Use) with its version and date, while technical specifications are listed for a device. Entries are marked TBD if needed.

**Vocabulary.** The skill's example abbreviation list serves both pathways. Alongside IND, IDE and IFU, it defines PMA as Premarket Approval, CFR as Code of Federal Regulations, GCP as Good Clinical Practice, ICH as International Council for Harmonisation, IRB as Institutional Review Board, ICF as Informed Consent Form and HIPAA as Health Insurance Portability and Accountability Act.